**Q: I've always assumed that starting work in Claude Managed Agents takes two calls, one to create the session and another to give it something to do. Is that still necessary?**

No, one call is enough. `sessions.create` in the Claude Managed Agents API accepts an `initial_events` parameter, which seeds the session with events at creation. The session starts working in the same call that creates it, so a coordinator agent, for example, can begin on its task right away. The parameter uses the standard Managed Agents beta header, `managed-agents-2026-04-01`. If you call it through the Anthropic Python SDK, check your version first, because `initial_events` on `sessions.create` needs `anthropic>=0.118.0`.